Pet owners using a sitter-matching app usually get their Claude API suggestions promptly, but a few reviews complain about very long waits. The developer has thirty logged requests and wants to know which of them to optimize for.

A latency goal in `/claude-api latency-optimize` can aim at one of three groups. Typical, or p50, is the middle request, with half faster and half slower. Slow, or p90, covers the slowest 1 in 10. Slowest, or p99, covers the slowest 1 in 100.

The complaints concern outliers, so p90 or p99 describes them better than p50. Sample size limits what can be shown, however. A p99 needs many tasks to measure reliably, and one drawn from a few dozen tasks is only a hint. With thirty requests, the developer can still choose p99, but should treat the figure as a hint until far more tasks have been timed.